**Runbook: an overnight prompt sweep on Claude using an OpenAI SDK client**

This runbook covers a long evaluation job that sends many prompts to the Claude API through the OpenAI SDK compatibility layer, Anthropic's way of letting OpenAI SDK code test Claude models. The layer is not considered a production-ready solution for most use cases.

**Before launch.** Set the base URL to `https://api.anthropic.com/v1/` and load a Developer API key from the Claude Console. If the job sets headers by hand, it may keep using `authorization`, which has full support. A personal or service account key scoped to the organization also needs `anthropic-workspace-id` on each request.

**While the job runs.** Rate limits are Anthropic's standard limits for `/v1/messages`. After each response, have the worker note how much room is left:

- `x-ratelimit-remaining-requests` reports the request capacity still unused.
- `x-ratelimit-remaining-tokens` reports the token capacity still unused.

Both headers keep their OpenAI names and are fully supported, so pacing code that already reads them needs no renaming.

**When capacity runs low.** Consult `x-ratelimit-reset-requests` and `x-ratelimit-reset-tokens`, the reset headers for the two limits. Read `retry-after` as well when scheduling another attempt. The layer fully supports all three.

**For the morning review.** Store the `x-request-id` header beside each prompt. This is where the Claude API request ID appears for calls made through the compatibility layer. It replaces the `request-id` header, so a logger written for that name must be switched over before the sweep begins.